An on-call assistant for a small hosting company lets Claude run shell commands to diagnose failing builds. Some sessions lose their cached history, and the developer suspects that command-line access needs its own caching setup.

The bash tool is not a special case. On the Claude API it is a standard client tool, and it has no special interaction with prompt caching, the feature that reuses a processed request prefix. The ordinary setup applies: `cache_control: {"type": "ephemeral"}` on the last tool in the `tools` array caches the definitions.

To explain the misses, the developer should compare consecutive requests against the general triggers. Changing `tool_choice`, changing `disable_parallel_tool_use`, or toggling images between present and absent invalidates the messages cache. Modifying tool definitions invalidates everything: tools, system and messages.